Nothing in the inventory-forecasting agent's prompts is dynamic. Each Claude model it uses has its own constant `system` text and its own constant `tools` array, so the team assumes preserved thinking cannot break. It still does when conversations cross models.

The prefix check asks whether the conversation before a replayed `thinking` block is unchanged. When one model prefix-checks blocks that another model produced, a different fixed prompt or tool set counts as a change, even though neither one ever varies on its own. The break appears as `system_rerendered`, `tool_set_changed` or `tool_schema_changed`.

Wherever one model checks another's blocks, both should receive identical `system` and `tools` values. The Preserved thinking documentation page lists which models read which blocks, so the team can see which model pairs need the shared prompt and tool list.